`allowedProviders`, `allowedAdminConsoleOrgUUIDs` and `allowNestedModelAccessUnderForceLogin` are Claude Code authentication and provider settings that go only in managed settings, the ones an organization deploys. `allowedProviders` limits which API providers a machine may use. `allowedAdminConsoleOrgUUIDs` lists the Enterprise Admin Console organizations whose settings a machine accepts. `allowNestedModelAccessUnderForceLogin` allows `--nested-model-access` on a self-hosted runner host that restricts login.